**An MCP server that publishes no card**

An existing Model Context Protocol (MCP) server keeps operating as before if it offers no pre-connection metadata document; clients still reach it over standard MCP connections and learn about it through runtime discovery. This holds because the feature that supplies such documents was designed as an optional, additive extension rather than a requirement. That extension is MCP Server Cards, chartered by SEP-2127, which was created on 2026-01-21 and has Final status.